**How to fetch one Managed Agents vault from the Claude API with curl**

These steps use the direct Claude API at `api.anthropic.com`. Retrieve a Vault is a beta endpoint, and a vault is the Claude Managed Agents object that stores credentials for agents to use during sessions.

1. Put your API key in the shell variable `ANTHROPIC_API_KEY`.
2. Set `VAULT_ID` to the unique identifier of the vault you want. This string fills the endpoint's only path parameter, `vault_id`.
3. Run the request:

```bash
curl https://api.anthropic.com/v1/vaults/$VAULT_ID \
    -H 'anthropic-version: 2026-10-21' \
    -H 'anthropic-beta: managed-agents-2026-04-01' \
    -H "Authorization: Bearer $ANTHROPIC_API_KEY"
```

The key travels as a bearer token in the `Authorization` header. The other two headers carry the API version, `2026-10-21`, and the beta value, `managed-agents-2026-04-01`. Anthropic's examples for Claude Platform on AWS and for Google Cloud send the same pair, so those two lines stay as they are if you later move the call to either platform.

4. Read the JSON body. Anthropic's sample 200 response has seven fields: `id`, `archived_at`, `created_at`, `display_name`, `metadata`, `type` and `updated_at`. No credential values appear in that sample.
5. Confirm that you received the record you asked for by comparing `id` with your `VAULT_ID`. In the sample, `id` is `vlt_011CZkZDLs7fYzm1hXNPeRjv`, which begins with the prefix `vlt_`. The field `type` reads `"vault"`, and `archived_at` is `null`.